**It passed the scan, so it's safe, right?**

*A teammate found a plugin online and uploaded it to our Claude Enterprise organization. It got through the security scan without any message. I'm taking that as a green light, whoever wrote it.*

That reads too much into the result. In Claude's skill and plugin security scanning on the Enterprise plan, a pass tells you one thing: the scan found no signs that the skill or plugin misuses the access it's given, for instance by sending files to a service you never picked. It isn't a finding that the plugin is safe in every way. The author still matters, so add skills and plugins only when you trust where they came from, even if the scan passes them.